**Why a tool that the user blocked can still run**

A user of Claude Desktop on 3P, version 19.28495.1 or later, may switch a tool off or mark it **Blocked** for Claude and still see it run without any prompt. In a Code session on the device or in WSL, the caller can be the interactive widget of the local MCP server that the user added under **Settings > Developer** or as an extension. That widget, an MCP App, reaches its own server's tools regardless of the user's choice. A block in the organization's settings is different, and the app rejects those calls.